**Vault credentials compared**

Vault credentials in Claude Managed Agents (beta) are held outside the sandbox, where `bash` and the file tools run. They come in two kinds.

| Kind | What sandbox code gets | What limits it |
| --- | --- | --- |
| Environment variable credential | A placeholder | The hosts the credential allows, its injection location, the environment's allowed hosts |
| MCP credential | Nothing, since it never enters the sandbox | The MCP server URL it is for |